Unit/value confusion on numerics is failure mode 7 in the catalog of Anthropic's clinical-note-extract skill, part of the healthcare plugin in anthropics/healthcare. It covers three errors in numbers extracted from clinical notes: raw and percent-predicted values being swapped, pre-bronchodilator and post-bronchodilator values being swapped, and implausible values being passed through, with FEV1 = 470% as the example. The skill prevents it with Rule 7, range-check numerics.